Fetching the zip of an organization-owned plugin with the Plugins API, which is available to Claude Enterprise organizations only, produces no event anywhere in the feed of activity that the Compliance API exposes. Member-owned plugins behave differently, though not reliably: an entry can be written for the download, yet the files are delivered whether or not that happens. Anyone asking "which archives were downloaded?" gets only a partial answer from the Compliance API Activity Feed.